A freelance app builder, Dmitri, has pages of scattered notes from AI Fluency for Builders on Claude Academy. He has one evening to review before the end-of-course test and does not know which notes deserve his attention.

The final quiz of AI Fluency for Builders states what its 8 questions revisit, and Dmitri can sort his notes under those headings:

- the 4D Framework and the builder's toolkit, both taught in the course
- writing product requirements and acceptance tests with AI
- how to evaluate what AI produces

Rereading his notes on each of these three areas prepares him for the ground that the quiz covers. He passes with a score of 80% or higher.